**Q: Month-end is coming and I have to explain our Claude bill internally. Is there an API that gives me token counts and the matching costs in one place, or do I stitch them together myself?**

A: Call the Usage and Cost Analytics API. It tracks token usage and costs for your organization, so both halves of "how many tokens did we use, and what did they cost?" come from one API. It serves Claude Console organizations as well as Claude Enterprise organizations.

Claude Enterprise organizations can reach it with an Analytics API key, which is an Enterprise Admin API key with the `read:analytics` scope that the primary owner creates in claude.ai. Anthropic's two product analytics APIs are aimed at other questions: Claude Code productivity, and Claude Enterprise engagement and adoption.